To tell Anthropic where a workspace's data should go under Enterprise Frontier Safeguards (beta), you work with two storage settings on the **Enterprise Frontier Safeguards** card. One, **Safety Case and Transcript storage**, directs Safety Cases and readable prompt and response copies. The other can't be skipped and presents no choice besides storage you own, and it receives the encrypted prompts, responses, and model reasoning known as Sealed Safety Data. Its label is **Sealed Safety Data storage**.